**Mounting the memory store in the Research Desk workshop**

Each filing analyst in Anthropic's Research Desk workshop (anthropics/cwc-workshops) writes what it learned into a shared memory store that the desk keeps. Mounting that store on analyst sessions is left unwritten in the app, marked by a `TODO(workshop-N)` stub with the number 5. A participant who wants to see the finished mount opens this file in the workshop's solutions folder:

```
src/lib/analysis.ts
```